Ingrid's logs for one Claude Code session on her company's servers show an ID starting with `cse_` from her launch script and an ID starting with `session_` from her hooks. She can't join the records or tell which one opens in the browser.

Both refer to the same session. In Claude Code self-hosted environments (public beta, Team and Enterprise plans), the wrapper, meaning the script that the runner starts in place of the Claude Code binary, gets `CLAUDE_CODE_REMOTE_SESSION_ID` in the tagged `cse_...` form and `CLAUDE_CODE_REMOTE_SESSION_UUID` in canonical UUID form. Lifecycle hooks see `CLAUDE_RUNNER_SESSION_ID` in `session_...` form. The UUID variables match across wrapper and hooks, which makes them a convenient join key.

To get the ID shown in the session URL, Ingrid swaps the `cse_` prefix for `session_`:

```bash
url_id="session_${CLAUDE_CODE_REMOTE_SESSION_ID#cse_}"
```